At a five-person design studio, the office manager collects odd web chores: pulling last month's invoices from a vendor's portal, checking whether a brand name is already trademarked, and building a list of nearby businesses to pitch. He asks whether one Claude plugin could cover them.

The TinyFish marketplace listing names all three among its common uses: downloading invoices, receipts and billing statements from a customer portal; public records and trademark search; and scraping tables, app reviews and local businesses for lead generation. The listing's other common uses are web scraping and data extraction behind logins and navigation, scraping public social media profiles and posts, website screenshots, research across many sources, and pulling live data from web apps.